Before a cease-and-desist letter is drafted or triaged, Claude needs to know whether the work belongs to a specific matter or to the practice as a whole. With matter workspaces turned on and no matter active, the prompt is: "Which matter is this for? Run `/ip-legal:matter-workspace switch <slug>` or say `practice-level`." When the `## Matter workspaces` setting shows `Enabled` as `✗`, no question is asked and practice-level context applies. The rule is part of the `cease-desist` skill in Anthropic's `ip-legal` plugin (`anthropics/claude-for-legal`).